**Q: What do `acceptEdits`, `default`, `dontAsk` and `plan` each do with a tool call in the Claude Agent SDK?**

Claude Code applies the permission mode at the fourth step of evaluation, once hooks, deny rules and ask rules have passed the call on. At that step:

- `acceptEdits` approves a defined set of file operations.
- `default` and `dontAsk` pass the call on to the allow rules.
- `plan` lets some calls reach your `canUseTool` approval callback, while others can go to auto mode's classifier instead.

The `default` and `dontAsk` modes differ later. When nothing has resolved a call, `dontAsk` skips the callback and denies the tool, though a mod you installed can still approve some such calls.